Before connecting a payment or deploy tool to a loop that runs slow tools in the background for the Claude Messages API, a developer should follow Anthropic's guidance on handling async tool output safely, because such a tool takes a risky step. A separate caution covers what tools return. A log from a real test run may carry text that came from somewhere the developer doesn't control, and the rule for that text is to treat tool output as untrusted.